**Q: We pointed our self-hosted Managed Agents server at an old mail relay that has no STARTTLS. I assumed it would just send anyway, but `check-mail` prints an error. What are my options?**

Expect the message `the server does not offer the upgrade`, which also appears in the server log of a self-hosted Claude Managed Agents server. The upgrade in question is STARTTLS, and the fix is to connect somewhere that offers it. Either use a different port on the relay that offers STARTTLS, through `mail.port`, or use a different mail server that does, through `mail.host`.

Port 465 won't solve it. That value triggers `mail.port: 465 is a port for TLS from the first byte`, whose fix is port `587`. Restart the server after the change.